One unpermitted model name is enough to put a Claude Opus 5.6 request at risk of a 400 error, even when the main model ID `claude-opus-5-6` is correct. Developers who use fallback models, a beta feature of the Messages API, should compare every model they list against the permitted fallback models before switching. The list to inspect is `fallbacks`, which the C# and Go SDKs capitalize as `Fallbacks`.